# The docket-watcher Managed Agent Template

Anthropic's anthropics/claude-for-legal repository on GitHub includes `docket-watcher`, a Claude Managed Agent cookbook for `POST /v1/agents`. A cookbook here means a starting point: the template will not work in production until a team adapts it. It is built from the same source as the `docket-watcher` agent in the litigation-legal Claude Code plugin, so the agent exists in both forms.

The agent monitors court dockets for the matters in an active litigation portfolio. State trial courts are covered through Trellis, and federal courts through CourtListener / PACER. For each active matter it performs four steps. It pulls the filings that are new since the last check, maps filing types to candidate deadlines, compares them with the matter's history and open deliverables, and produces two outputs: a docket status report and a structured deadline feed.

The word "candidate" matters. The template's README states that computed deadlines are "leads, not calendar entries." The agent recommends a date, and a licensed attorney must verify it against the controlling local rule, standing order and case management order before docketing it. The stated reason is that missing a court deadline has malpractice consequences.

The README also explains why a computed date can be wrong. Deadline rules differ by jurisdiction, court, judge and local rule, and a standing order or a case-specific case management order can modify them. Judges override defaults by individual order, and local rules change. Even the dates on the docket need checking, because the date on which the clerk actually docketed service may differ from the date the docket displays.